**An idle extension service worker**

The Claude in Chrome extension has a service worker that can go idle while Claude Code is connected to the browser. Choosing "Reconnect extension" from Claude Code's `/chrome` menu is the fix for that state. When the idle worker interrupts Claude's browser actions, the error that Claude Code users see reads "Receiving end does not exist".